The Brex integration in the Claude marketplace, which connects Brex to Claude for automating a company's finances, includes four user lookup tools among its ten:

- `get_user_by_id`
- `get_user_myself`
- `list_users`
- `list_users_by_name_or_email`

Two of the names start with `get_user_` and two with `list_users`. The other six tools on the listing relate to cards, expenses, limits, expense policy and reimbursements.